On Claude's Team and Enterprise plans, members get the scientific research tools in two stages. An Owner acts first, and can do so only after the beta feature has become available for the organization: the Owner opens **Organization settings > Claude Science**, selects **Set up**, and completes the steps. Members then enable it by visiting claude.ai/science and choosing **Turn on Claude Science**. That second stage is skipped for members who had Claude Science installed for them by an Owner.